**Preparing a container image for Claude Desktop SSH sessions**

Mei-Ling maintains the development image for her team and rebuilds it weekly. Colleagues want Claude Desktop SSH sessions to run inside the container, which publishes no SSH port, and they ask what the image must provide.

They will connect with a `ProxyCommand` entry in `~/.ssh/config` that starts an SSH server in the container for each connection:

```text
Host devbox-container
  User dev
  ProxyCommand ssh build.example.com docker exec -i devbox /usr/sbin/sshd -i
```

Three requirements apply:

* The container has the OpenSSH server.
* The container has a host key that persists across image rebuilds, which matters for Mei-Ling's weekly rebuild.
* `ssh` logs in as the container user, `dev` in this entry, without prompting.

Each colleague can test by running `ssh devbox-container` in a terminal until it opens a shell in the container with no prompt.